**Client-side compaction with a single summary message**

Client-side compaction means the application, not the Claude API, shortens the conversation. One approach for Claude Fable 5.1 replaces the whole history with one summary message plus the new user turn, and nothing else. Because no thinking blocks carry over, none can fail the prefix check, the API's test that the system prompt, tool list and earlier messages before a thinking block are unchanged. The model then thinks afresh on the compacted conversation.